With Claude 3-era models, a developer who wanted to write the start of Claude's reply and let the model finish it had two routes. Ending the conversation with an assistant-role message that held the partial text was the Messages API method. Typing the partial text straight into the prompt string was the Text Completions API method. A reference answer in the evaluation set of Anthropic's Claude Cookbook retrieval augmented generation (RAG) guide, dated July 2024, describes both for those older models. The technique is known as pre-filling or mid-response prompting.